**Do I have to rewrite each MCP tool's schema by hand to register it on my agent?**

*There are quite a few tools on our server and I'd hate to retype them for Claude Managed Agents.*

Generate the declarations instead. List the tools on the MCP (Model Context Protocol) server, then declare each as a `custom` tool on the Managed Agents (beta) agent. The three MCP fields `name`, `description` and `inputSchema` correspond one to one to the custom tool's `name`, `description` and `input_schema`. In Python:

```python
from typing import Any, cast

def to_custom_tool(tool):
    return {
        "type": "custom",
        "name": tool.name,
        "description": tool.description or tool.name,
        "input_schema": cast(Any, tool.inputSchema),
    }
```

A description must be non-empty, and the `or` falls back to the name. The `cast` passes the schema unchanged. Most schemas work as they are, though reference keywords such as `$ref` are rejected and need inlining.